**Creating and managing subagents from Claude Code 2.1.198**

Setting up a new subagent or changing an existing one in Claude Code was done, as of the July 1, 2026 release, either by asking Claude to do it or by editing `.claude/agents/` by hand. These two routes were the recommended replacements because version 2.1.198 removed the wizard formerly opened with `/agents`.